An apartment-lease explainer on `claude-sonnet-5-6` lost its connection two clauses into a summary. The developer has the saved text in a variable and a blank string where the follow-up prompt should go.

On Claude 4.6 and later models, the continuation request to the Messages API carries a user message containing the partial response and an instruction to continue. A sample wording is:

```text
Your previous response was interrupted and ended with [previous_response]. Continue from where you left off.
```

The placeholder `[previous_response]` is replaced by the partial response saved before the error, here the two finished clauses. The app sends this as a new streaming request and appends what comes back.

Claude 4.5 and earlier models use a different form, with the partial text starting a new assistant message. If the broken stream used structured outputs or strict tools, no continuation prompt applies: discard the output and send the request again.